`always_ask` only protects a tool in Claude Managed Agents (beta) if someone actually looks at the calls it pauses. The policy holds a call for your approval, and your client answers the confirmation request. A client that allows each one without showing it to a person is the same as `always_allow`, the policy that runs calls with no approval. Review every paused call before allowing it.